**Hitting the usage cap earlier than last month**

Developers at Leilani's company began running into their token allowance sooner, though their work hadn't grown. The heaviest complaints came from those who let Claude approve its own steps. Leilani manages the third-party deployment of Claude Desktop and had left the cap untouched.

The counting had changed. For third-party deployments, v6.6395.0 (2026-11-17) changed the token limit set with `inferenceMaxTokensPerWindow`, and the figures in Settings > Usage, to count two more things: Auto mode's built-in safety check, and requests that were stopped. People reach the limit sooner as a result, most of all in Auto mode.

Since Settings > Usage counts the same extras, its figures from before and after the update aren't measured alike. Leilani can look at the new figures and decide whether to raise `inferenceMaxTokensPerWindow`.